**LSVP use cases in Claude chats**

An approved Life Sciences Verification Program (LSVP) use case, assigned to a member by their admin, determines how LSVP access applies after Claude Science's move into Claude. With exactly one assigned use case, it applies in the member's Claude chats. A member with more than one, with High-risk use cases included in the count, chooses a use case for each chat. The admin can confirm which use cases a member has.